# Briefing: Verification Points and the Simplest Approach

**Document.** "Building multi-agent systems: When and how to use them" appeared on January 23, 2026, as the first in a series of Anthropic posts on multi-agent systems. It concentrates on the orchestrator-subagent pattern, a hierarchical model in which a lead agent spawns and manages specialized subagents for specific subtasks.

**Closing advice.** On choosing between a single agent and several, Anthropic writes: "Start with the simplest approach that works, and add complexity only when evidence supports it."

**The verification requirement.** The last of the article's three checks before adopting multiple agents is that clear verification points exist, meaning places where subagents can validate work without needing the full context. Verification by nature requires little context transfer, so a verifier can blackbox-test a system without the history of how it was built. The article lists quality assurance, compliance checking, output validation, and factual verification as areas where verification subagents are effective.

**A qualification.** According to the article, more capable orchestrator models such as Claude Opus 4.5 are increasingly able to evaluate subagent work directly, without a separate verification step. Verification subagents remain valuable with less capable orchestrators, when verification requires specialized tools, or when a team wants to enforce explicit checkpoints in its workflow.

**Further reading.** The article points to "Building effective agents" for single-agent patterns, "Effective context engineering for AI agents" for context management strategies, and "How we built our multi-agent research system" for a deep dive into Anthropic's multi-agent research system.